**Pasting the rink handbook into message one**

An ice rink's scheduling agent only works well when it knows the resurfacing intervals, the league calendar and the staff's procedure for resolving clashes. The developer's workaround is to paste all of it at the top of the history array in his Messages API loop. With a hosted loop he will no longer maintain that array, and he fears the agent will start blind.

In Claude Managed Agents (beta, header `managed-agents-2026-04-01`), the session does store history server-side, but supplying context remains the developer's job and choice. There are three routes: the system prompt, which lives on the agent definition; file resources; and skills.

He might, for example, put the resurfacing rules in the system prompt, provide the league calendar as a file resource, and deliver the clash procedure as a skill.